"How context affects Claude's performance and cost" is an entry in the "Going deeper" part of Claude Academy's "How AI works" collection. It teaches where Claude's answers come from and where a user might be using more tokens than expected, tokens being the unit in which Claude usage is measured. It also teaches how to be intentional about the tradeoff between cost and quality.